A brewery's ordering tool keeps its setup in files, and the developer applies them with the `ant apply` command. She is writing a file for an agent that should count kegs each night, and she can't decide where the instruction itself belongs.

What she is defining is a scheduled deployment, the beta Claude Managed Agents feature that starts sessions on a cron schedule. Each deployment needs at least one initial event to begin a session's work. In a deployment file for `ant apply`, the text written below the frontmatter, the block of settings at the top of the file, becomes that event as a `user.message`.

So she types "Count the kegs and flag anything running low." under the frontmatter. Every session that the deployment starts opens with those words.